**How long does Claude Code keep subagent transcripts?**

Thirty days by default. Claude Code deletes subagent transcripts automatically after the retention period set by `cleanupPeriodDays`, following its retention sweep rules. A transcript is the saved record of a subagent's conversation, stored as `agent-{agentId}.jsonl` in `~/.claude/projects/{project}/{sessionId}/subagents/`.

Until that cleanup, the transcripts persist within their session and survive compaction of the main conversation. If you look for a subagent's file from an old session and it is missing, compare the file's age with your `cleanupPeriodDays` value.